Dmitri maintains the website of a regional travel magazine. His editor asks three things: whether AI tools cite the magazine's articles, whether their automated bots visit the site, and how many readers click through from AI-generated search answers.

Markifact's listing for AI Search Visibility by Markifact, a plugin in the Claude marketplace, speaks to all three and names a data source for each. Markifact says that its AI Search Visibility MCP tracks AI citations and AI crawlers, the bots that the editor has in mind, with Microsoft Clarity. For the click question, the listing says the MCP reports AI Overviews and AI Mode clicks from Search Console. Dmitri can tell his editor that, by Markifact's account, the citation and crawler tracking relies on Microsoft Clarity, while the click reporting draws on Search Console.